**Q: We corrected the collector URL in our custom manifest for the Claude Office add-ins, and people have reopened the task pane since. Existing users still send nothing. Isn't a reload enough?**

Not for that channel. When the Claude for M365 OpenTelemetry collector address (`otlp_endpoint`) is set in the manifest URL or in an Entra ID claim, a corrected address takes effect for already connected users only after they log out and sign in again.

Warn people before you ask them to do it: logging out deletes their saved Outlook conversations and writing style. By comparison, a correction made in the Claude admin console takes effect the next time the add-in for Excel, PowerPoint, Word, or Outlook loads.